**Q: My understanding is that Notion only picked up Claude Code once it was a finished product, like any other customer. Is that right?**

No. According to the claude.com page for the on-demand webinar "Building with Claude Code: Inside Notion's AI development workflow", Notion was involved during Claude Code's early development. It served as a design partner to Anthropic, and the page describes that role as "providing critical feedback that shaped the product."

The webinar treats this as one of its key stories. Its list of what viewers will learn includes "Notion's experience as a Claude Code design partner and the feedback that shaped the product." The page does not itemize that feedback or tie it to particular Claude Code features.